SEP-3392 (created 2026-09-25) was motivated partly by official Model Context Protocol (MCP) extensions carrying no stability signal. Under SEP-2133, an Extensions Track SEP was the only gate, after which maintainers could change an official extension at any time without Core Maintainer review. Repositories signaled maturity in different, undefined words: `ext-auth` used `specification/stable/` and `specification/draft/`, `ext-tasks` labeled its schema snapshots "Stable" and "Development", and `ext-skills` published `specification/stable/`. Implementers could not tell a settled extension from one still being reworked.